Systematic selection, as presented in the audit-support skill of Anthropic's finance plugin, is a way of sampling items for SOX control tests by taking every Nth item from a random starting point. The skill recommends it when the population is sequential and even coverage across the period is wanted. It lists even coverage and simple execution as the advantages. The disadvantage it names is that periodic patterns in the population could bias the results.